An expense-tracking product reads receipts and needs the model to call its "save expense" function. On Claude Sonnet 5, the developer guaranteed that call by making the request require it. The same request returns an error on Claude Sonnet 5.6.

Requiring a tool call this way is called forced tool use, and Claude Sonnet 5.6 rejects it. The migration step is to replace forced tool use with `auto` and strict tools. In the Messages API request, the developer switches the forced setting to `auto` and makes the save-expense tool a strict tool. Anyone using strict tools on Claude Sonnet 5.6 should also handle output that fails the schema.

The replacement applies to code coming from Claude Sonnet 5, Claude Sonnet 4.6, Claude Sonnet 4.5, Claude Sonnet 4, Claude Haiku 5.5, or Claude Haiku 4.5. It isn't a listed step for migrations from Claude Sonnet 5.5.